**Writing a startup check in Python. I want it to log whether `claude-haiku-5-5` accepts `disabled` or `between_tools` before my service sends traffic. What's the call?**

Retrieve the model with the Anthropic Python SDK, confirm that `capabilities` is present, then read the `supported` flag for each of the two thinking-off values:

```python
client = anthropic.Anthropic()

model = client.models.retrieve("claude-haiku-5-5")

if model.capabilities:
    types = model.capabilities.thinking.types
    print("disabled:", types.disabled.supported)
    print("between_tools:", types.between_tools.supported)
```

`client.models.retrieve` queries the Models API. Both names are values for `thinking.type` on the Claude Messages API that stop Claude from reasoning before it answers. Sending one whose flag is `false` gets a 400 error, so a startup check catches the mismatch early.